`PreToolUse` has two entries in the migrated `hooks.json` shown by the plugin-dev toolkit's hook migration guide for Claude Code (anthropics/claude-plugins-official). Both are prompt hooks, meaning an LLM evaluates a natural language instruction and no script runs. One matches `Bash` and the other matches `Write|Edit`:

```json
"PreToolUse": [
  {
    "matcher": "Bash",
    "hooks": [
      {
        "type": "prompt",
        "prompt": "Validate bash command safety: destructive ops, privilege escalation, network access"
      }
    ]
  },
  {
    "matcher": "Write|Edit",
    "hooks": [
      {
        "type": "prompt",
        "prompt": "Validate file write safety: system paths, credentials, path traversal, content secrets"
      }
    ]
  }
]
```